**Design language in prompts to Claude**

Specific design language in a prompt pushes Claude toward stronger execution than its default output when it creates a file such as a spreadsheet. Two examples of these cues are "expert-grade execution" and "surgical precision and craft". Claude Academy's vendor comparison prompt uses both, ending with: "This spreadsheet should be extremely well-designed. Think: professional not playful, expert-grade execution, and surgical precision and craft."